**Four roadmap problems and the skill that covers them**

A dependency slips and dates have to move. New information arrives and priorities have to shift. A fresh initiative needs a place, so something else must make room. A team has no roadmap and wants a Now/Next/Later view, which groups work by how soon and how firmly it is planned, built from nothing. Anthropic's Product Management plugin assigns all four of these cases to one skill, roadmap-update.